**Q: What's the fastest way to try an MCP tunnel on my laptop? And can I just ship that same setup afterwards?**

For local testing, run the tunnel with Docker Compose and provision credentials manually, which means copying the tunnel's domain and token out of the Claude Console and uploading your CA certificate yourself. That combination is the shortest route to seeing Claude call a private MCP server, and it is what the quickstart for MCP tunnels on Claude Platform (research preview, access by request) uses.

Treat it as a test setup. When you move to production, follow one of the two dedicated deployment guides: "Deploy with Helm" or "Deploy with Docker Compose". Docker Compose remains an option in production, but through its own guide rather than the quickstart's files.